`user.message` is the event type that carries a user's message to a Claude Managed Agents session. In the TypeScript SDK it is delivered with the beta method `client.beta.sessions.events.send`, which takes the session ID first and then an object holding an `events` array. The event's `content` is an array of blocks, and a text block has the form `{ type: "text", text }`.

```typescript
await client.beta.sessions.events.send(session.id, {
  events: [
    {
      type: "user.message",
      content: [{ type: "text", text: "Review the auth module" }],
    },
  ],
});
```